The `model` key of `compaction_control` selects which model writes the summary during SDK-based compaction, the process in which the Anthropic Python SDK's `tool_runner` (SDK 0.74.1 or later) replaces conversation history with a summary. It allows a faster or cheaper model to handle summarization. The November 24, 2025 Claude Cookbook shows Haiku in this role:

```python
compaction_control={
    "enabled": True,
    "model": "claude-haiku-4-5",
}
```

Using a different model for summaries is one reason to choose SDK-based compaction, and running an older model is the other. The cookbook otherwise recommends server-side compaction for Opus 4.6.